**House rules for a coding assistant that writes Anthropic C# SDK code**

A team that lets an automated assistant write Claude API code in C# might give it these working rules.

**Rule 1: write first, then let the compiler correct names.** Begin with a minimal `Program.cs` and fill in the fields that the feature requires. When a type name is unknown, choose one that follows the SDK's namespace naming pattern, build, and repair it from the error text. Spending turns on reflection or XML-doc inspection to discover names beforehand is the slower route.

**Rule 2: treat a beta request as the ordinary request with small additions.** The object is still `new MessageCreateParams` with `Model`, `MaxTokens` and `Messages`. It gains a `Betas` list naming the feature's flag, and the user turn is a `BetaUserMessageParam` where a non-beta request has a `UserMessageParam`. Context editing, a beta feature, shows the pattern:

```csharp
using System;
using Anthropic;
using Anthropic.Models.Beta.Messages;

AnthropicClient client = new();

var response = await client.Beta.Messages.Create(new MessageCreateParams
{
    Model = "claude-opus-5-6",
    MaxTokens = 4096,
    Betas = ["context-management-2025-06-27"],
    Messages = [ new BetaUserMessageParam { Content = "Hello, Claude" } ],
    ContextManagement = new BetaContextManagementConfig
    {
        Edits = [new BetaClearToolUses20250919Edit { Keep = new BetaToolUsesKeep(3) }]
    },
});

Console.WriteLine(response);
```

`ContextManagement` is the feature-specific field here. The remaining lines are the beta skeleton.

**Rule 3: never put `await foreach` straight on `client.Models.List()`.** This is a frequent compile error. The method's return type is `Task<ModelListPage>`, and a `Task<...Page>` is not async-enumerable. Write `var page = await client.Models.List();` first and iterate over the page afterwards, using `foreach` on `page.Items` for that one page or `await foreach` on `page.Paginate()` for all pages.